**Q: I assumed each Haiku extraction gets sent to Opus as its own conversation turn. Is that how the sub-agent recipe does it?**

No. "Using Haiku as a sub-agent" (Claude Cookbook, published March 13, 2024) sends Claude Opus 5.5 a single user message containing a single text content block. That text has three parts: the user's question, a request for matplotlib code, and the combined output of the Claude Haiku 5.5 sub-agents beneath the heading "Extracted Information:". In Python, where `QUESTION` is the question and `extracted_info` is the merged extraction:

```python
messages = [
    {
        "role": "user",
        "content": [
            {
                "type": "text",
                "text": f"Based on the following extracted information from Apple's earnings releases, please provide a response to the question: {QUESTION}\n\nAlso, please generate Python code using the matplotlib library to accompany your response. Enclose the code within <code> tags.\n\nExtracted Information:\n{extracted_info}",
            }
        ],
    }
]
```